Without `clear_thinking_20251015` in a Claude API request, Opus and Sonnet models fall back on version-dependent defaults for thinking from earlier turns.

| Class | Keeps all prior thinking | Keeps thinking only for the turn in progress |
| --- | --- | --- |
| Opus | Claude Opus 4.5 and later | Claude Opus 4.1 and earlier |
| Sonnet | Claude Sonnet 4.6 and later | Claude Sonnet 4.5 and earlier |

Including the strategy, which is part of the beta context editing feature, overrides whichever default applies.